A creative agency is about to move all its staff from the cloud-provider version of Claude Desktop to Claude Enterprise. Yuki, an art director, has a client pitch deck and several mockups in the app and asks IT whether they will follow her.

They won't. Designs, slide decks, and design systems that users added on their computers are not migrated. They stay on the computer, in the application-data directory of Claude (third-party), which is the name for the app on the cloud provider.

Timing matters because the agency chose to move everyone to Claude Enterprise. With that option, IT should have users export the designs and decks they need before the move. Yuki exports her pitch deck and mockups first, and IT changes the configuration afterward.